**Worked example: storing the SMTP password and testing mail on Kubernetes for self-hosted Claude Managed Agents**

An operator named Priya runs self-hosted Claude Managed Agents on Kubernetes and has already added the `mail` settings for risk detection alerts. Her SMTP server requires a sign-in, so the server needs `CMA_MAIL__PASSWORD` in its environment. Had no sign-in been needed, she would have removed `username` and skipped the password.

She runs the first command by itself, types the password and presses Enter, which keeps the value out of her shell history:

```bash
IFS= read -rs SMTP_PASSWORD
```

Next she writes it into the `cma-server-keys` Secret:

```bash
[ -n "$SMTP_PASSWORD" ] && printf '{"data":{"CMA_MAIL__PASSWORD":"%s"}}' "$(printf %s "$SMTP_PASSWORD" | base64 | tr -d '\n')" \
 | kubectl -n cma-server patch secret cma-server-keys --type merge --patch-file /dev/stdin
unset SMTP_PASSWORD
```

The pipeline base64-encodes the password, wraps it in a JSON patch and merges it, so the Secret's other keys stay in place. Priya sees `patched`, the sign of success. Her values leave `server.secretName` unset; where it is set, that name replaces `cma-server-keys` in the command.

The new settings take effect after a restart. Priya knows that restarting fails a risk detection check that is running at that moment. After the restart she sends a test message:

```bash
kubectl -n cma-server exec deployment/cma-server -- /usr/local/bin/cma-server check-mail \
  -config /etc/cma-server/config.yaml -to user@example.com
```

With a real address in place of `user@example.com`, the output tells her whether the SMTP server accepted the email. She repeats the command for each recipient.